**The "first host" of an MCP tunnel on Docker Compose**

When a Claude Enterprise MCP tunnel runs on several Docker Compose hosts, "first host" means the one that you set up first. It ran the setup component, unless you use your own server certificate. The other hosts are called added hosts. An added host uses the first host's server certificate and its certificate authority (CA).